**When Claude says click at (0, 0), is that the corner of my monitor, the browser window, or something else?**

It's the top-left corner of the rendered page. The Claude API's browser use tool (`browser_toolset_20260801`) expresses coordinates in viewport pixels, meaning the pixel space of a full-viewport `screenshot`. No desktop and no window frame surround that space.

You never declare display dimensions for this toolset. Supported models, `claude-sonnet-5-5` among them, infer how big the viewport is from the screenshots your executor returns. For that reason, keep every screenshot one consistent size throughout a session instead of letting the dimensions vary from one capture to the next.